Kenji's logistics team noticed that their server lists its shipping operations in a shuffled sequence each time a client asks, even though nobody has added or removed anything. The code reads them from an unordered collection, and he wonders whether the shuffle matters.

It does. Model Context Protocol (MCP) version 2026-07-28 says servers SHOULD return tools, the operations a language model can invoke, in a deterministic order. That means the same ordering across `tools/list` requests whenever the underlying set of tools has not changed. Two benefits follow. Clients can cache the tool list reliably, and LLM prompt cache hit rates improve when the tools are included in the model's context. Kenji fixes his server by putting the tools in a stable sequence before building the response, so repeated requests for an unchanged set come back in identical order.